**Q: My OAuth migration is going to take most of the week, and I close my terminal every night. How do I get back to the same Claude Code session each morning?**

Give the session a name, then resume it by that name. Inside the Claude Code session, run:

```text
/rename oauth-migration
```

Later, from your shell:

```bash
claude --resume oauth-migration
```

That picks the named session back up, which suits work spanning several days. If the session you want is simply the last one you used, `claude --continue` resumes the most recent session. Naming is the safer route when you work on other things in between, because the most recent session may no longer be the migration.